**Review: a draft configuration profile for Claude Duet for Mac**

An admin submitted these enforced values for the preference domain `com.anthropic.aibo.macOS`, which configures Claude Duet for Mac (Team plans, and Enterprise plans in the private beta).

| Key | Draft value |
|---|---|
| `computerUseEnabled` | `false` |
| `disableAutoUpdates` | `true` |
| `bootstrapUrl` | set |
| `bootstrapEnabled` | `false` |
| `deploymentMode` | `3p` |

**Comment 1: `computerUseEnabled`.** The draft's note says this key disables "apps and folders." It turns off only computer use, the beta feature in which Claude clicks and types in allowed apps. Folders, which let Claude search and read files in added folders, aren't turned off by it.

**Comment 2: the planned fallback.** The note proposes covering folders with a hook or a Read rule. Restricting computer use or folders with hooks isn't supported, and rules written for other tools, Read included, apply to neither feature.

**Comment 3: `disableAutoUpdates`.** The value is valid, but the note tells members to update manually. With `true`, Check for Updates is off as well, so add a plan to deploy new versions.

**Comment 4: the account block.** The last three rows are meant to block all Claude accounts and won't. The block needs `inferenceProvider` or `bootstrapUrl`, paired with `deploymentMode` set to `3p` or `disableDeploymentModeChooser` set to `true`. Because `bootstrapEnabled` is `false`, `bootstrapUrl` doesn't count. Remove that value or set `inferenceProvider`. Setting `deploymentMode` to `1p` would lift the block.

**Comment 5: inheritance.** The note assumes Claude Desktop's profile fills the gaps. Computer use and folders take its computer use, folder, and organization limits, but not its tool policies, and its other keys, such as proxy settings, aren't read.